The `workspace_role` field of Update Service Account Workspace Member, a beta Claude API endpoint that changes a service account's role in a workspace, accepts four values:

- `"workspace_admin"`
- `"workspace_developer"`
- `"workspace_restricted_developer"`
- `"workspace_user"`

These strings are the values of the type `BetaNoBillingWorkspaceRole`. Whichever one is sent in the request body replaces the role that the service account currently has in the workspace.